`allowed-tools` is a YAML frontmatter field of Claude Code slash commands. In the example interactive commands of the command-development skill's interactive-commands reference (plugin-dev plugin), the field lists `AskUserQuestion`, the tool that asks the user questions, next to the tools that act on the answers. The confirmed-deletion example pairs it with `Bash`:

```markdown
---
description: Command with confirmation
allowed-tools: AskUserQuestion, Bash
---
```

Examples that generate configuration files use `allowed-tools: AskUserQuestion, Write` instead.